To save money, a student group runs its campus ride-share board at the default address that its hosting provider assigns to every project. The group wants all Claude users to be able to log in, and plans to enter that address as the homepage.

That address won't qualify. When a Sign in with Claude OAuth app (a beta feature) is published, its homepage must be set and must sit on a domain of the group's own. A domain shared by a hosting service is not accepted.

The group therefore needs its own domain, entered as the homepage on the **Appearance** tab or in the **Prove your domain** checklist step on the app's page in the Claude Console. Someone must also be able to change that domain's DNS records. The exception is a domain that the organization has already proven.